While building a podcast script editor, a developer adds a mid-session rule, "keep every segment under two minutes". He assumes Claude's servers will remember it, and starts looking for an ID to reference or delete later.

No stored object exists to look up. Mid-conversation system messages are a request-shape capability of the Messages API, meaning the feature is a way of arranging the request: a `role: "system"` entry sits inside the `messages` array sent to `/v1/messages`. The entry flows through the standard inference path, and nothing is stored server-side after the response.

In practice the editor holds the rule in its own conversation history and sends it at its position in `messages`. The system message should directly follow a user turn and either precede an assistant turn or end the array. This works on supported models such as Claude Sonnet 5.5 and Claude Opus 5.5.